**I've got a scheduled task in Claude that uses Google Calendar. At some point I clicked "Allow for all scheduled runs" and now it changes things without checking with me. How do I take that back?**

Open the scheduled task, set it to **Manual**, and remove any approval listed under **Always allowed**. Do both steps.

What you're seeing is the expected effect of that button: choosing **Allow for all scheduled runs** when Claude asks lets later runs use that tool without asking. Every scheduled task also carries its own approval mode, so if you have other tasks that use Google Calendar and want to approve their changes, select **Manual** on each of them.